**We negotiated a discount. Does our Claude Tag spend limit count the discounted amount or the sticker price?**

The date and your usage page decide that. Starting January 1, 2027 (UTC), most organizations' spend limits count usage after any negotiated discount. Before that date, they count usage at list price. The spend limit is the monthly cap on how much of the usage balance Claude Tag can use.

Because the change covers most organizations rather than all, check `claude.ai/admin-settings/usage/claude-tag`. If the page says it shows "list-price spend," your limits count list price. Any discount still applies to your invoice.